A gardening app has a JPEG on disk, and its Python developer wants Claude to look at it without turning it into a long encoded string first.

The Files API handles this in two steps: upload the image, then cite the returned ID in a Messages API call. The file is opened in `"rb"` mode, and the upload takes a tuple of file name, file object and media type. This Python SDK example uses `claude-opus-5-6` and expects `vision-example.jpg` in the working directory:

```python
client = anthropic.Anthropic()

with open("vision-example.jpg", "rb") as f:
    file_upload = client.files.upload(file=("vision-example.jpg", f, "image/jpeg"))

message = client.messages.create(
    model="claude-opus-5-6",
    max_tokens=1024,
    messages=[
        {
            "role": "user",
            "content": [
                {
                    "type": "image",
                    "source": {"type": "file", "file_id": file_upload.id},
                },
                {"type": "text", "text": "Describe this image."},
            ],
        }
    ],
)
print(message.content)
```

File sources do not work on Amazon Bedrock or Claude Models on Google Cloud (Google managed).